Claude Code v2.1.314 or later can refuse prompts in a session that would otherwise run on a saved claude.ai login. It does so when server-managed settings are the selected managed source, those settings neither set a helper nor name Anthropic's API address, and either the machine's managed settings file or MDM policy enables a cloud provider or some source sets a non-Anthropic API address. Both halves must be true. The underlying cause is that the file or policy contains an `apiKeyHelper`, which has no effect while server-managed settings are selected.